The `/review-contract` skill in the Legal plugin of Anthropic's knowledge-work-plugins repository lists six examples of RED (Escalate) deviations. They are uncapped liability or no limitation of liability clause; unilateral broad indemnification with no cap; IP assignment of pre-existing IP; no DPA (Data Processing Agreement or Addendum) offered when personal data is processed; unreasonable non-compete or exclusivity provisions; and governing law in a problematic jurisdiction with mandatory arbitration. RED is the rating for clauses that need escalation.